Extracting specific information from large, unstructured data sources is the ability tested by two benchmarks, BrowseComp and DeepSearchQA. Anthropic cited improvements on both as its evidence on research, one of three dimensions of finance work alongside analysis and creation. In practice, it said, users could hand over a dense set of documents and get a specific, focused answer rather than a simple summary. In that February 5, 2026 finance article, Anthropic claimed best-in-class standing on all three dimensions for Claude Opus 4.6.